**Q: Claude Tag setting value: which type tells me what level it came from?**

That type is `BetaClaudeTagSettingSource`. In the beta Claude Tag API it names the settings level that a value comes from. It is a union of six types. Three of them are `BetaClaudeTagSlackChannelSettingSource`, `BetaClaudeTagSlackWorkspaceSettingSource` and `BetaClaudeTagSlackParentChannelSettingSource`, and there are three more besides. The union is open-ended: more types can be added. A similarly named object with a plural ending, `BetaClaudeTagSettingSources`, is the one that reports, setting by setting, the level each value in `settings` comes from.